**Q: Quick one: how do I grab a picture of the literature map Claude drew in our chat?**

Hover over the map. When Claude has drawn a literature map inline in a conversation, showing clusters of papers grouped by claim and tension lines where camps disagree, hovering over it brings up options to copy it as an image. That covers the case where you want a picture of the map as it stands. If your aim is to keep iterating on it across the review, for example by adding a paper later and redrawing, ask Claude to turn the map into an artifact, which keeps it live.